**Q: Our remote MCP server saves elicitation state. How should we work out which user that state belongs to?**

Derive the identity from MCP authorization, the OAuth flow between the MCP client and the MCP server. The 2026-07-28 Model Context Protocol (MCP) specification requires that, for remote MCP servers, user identification MUST come from credentials acquired through MCP authorization when possible, and the `sub` claim is one example of such an identifier.

This rule applies when your server stores state for elicitation, the feature through which a server requests information from users via the client. Storing state is optional with the multi round-trip requests mechanism. Once you store it, the state MUST be securely tied to individual users, and the storage MUST be protected against unauthorized access.